**Required fields in `marketplace.json`**

`marketplace.json` defines a Claude Code plugin marketplace and is saved at `<marketplace>/.claude-plugin/marketplace.json`, for example `my-marketplace/.claude-plugin/marketplace.json`. Three top-level fields are required: `name`, `owner`, and a `plugins` array. Each object in that array is called a plugin entry, and every entry needs its own `name` plus a `source` that tells Claude Code where to fetch the plugin.

```json
{
  "name": "my-marketplace",
  "owner": { "name": "Your Name" },
  "plugins": [
    { "name": "my-first-plugin", "source": "./plugins/my-first-plugin" }
  ]
}
```